**Streaming events from scripts that run in the background**

Scripts running in the background can have their events streamed into Claude Code, Anthropic's coding agent for the terminal. That capability was among the additions in release 2.1.98, the same release that brought the Google Vertex AI setup wizard and `CLAUDE_CODE_PERFORCE_MODE`. The tool that does the streaming is named Monitor.